Resumable Messages, a beta feature, changes what a `content_block_stop` event can contain in a Claude Messages API stream. When the request enables it, this block-ending event can have `incomplete: true`. A block marked that way is not part of the final `content`. Don't parse its tool input, and don't wait for its thinking signature.